**The parts of a JQL query**

JQL is the query language used to search Jira issues. The JQL reference in the jira-api skill, part of the jira plugin in anthropics/claude-tag-plugins, breaks it into clauses, operators, logic and sorting.

A clause names what is being tested. The listed clauses are `project`, `issuetype`, `status`, `statusCategory`, `priority`, `resolution`, `assignee`, `reporter`, `creator`, `labels`, `component`, `fixVersion`, `affectedVersion`, `sprint`, `epic` (also written `"Epic Link"`), `parent`, `summary`, `description`, `comment`, `text`, `created`, `updated`, `resolved`, `due`, `lastViewed`, `key`, `id`, `watchers` and `votes`. Of these, `text` performs a full-text search. Custom fields have two spellings: `cf[NNNNN]`, with the field's number in brackets, or the field's name in quotes, as in `"Custom Field Name"`.

An operator relates the clause to a value. The symbols are `=`, `!=`, `>`, `>=`, `<` and `<=`, along with `~`, which means contains, and `!~`. The word operators are `IN`, `NOT IN`, `IS EMPTY`, `IS NOT EMPTY`, `WAS`, `WAS IN`, `WAS NOT IN` and `CHANGED`.

Conditions are joined with `AND`, `OR` and `NOT`, and parentheses group them. Sorting follows the pattern `ORDER BY <field> [ASC|DESC], <field> ...`, so several sort fields can be given, separated by commas.

```
project = PROJ AND (assignee IS EMPTY OR summary ~ "login") ORDER BY priority DESC, created ASC
```

Here `PROJ` is a placeholder project key, the parentheses group two alternatives, and two fields determine the order.